**Instructions overlooked right after a tool call**

An agent loop returns tool results to Claude Opus 5.6 and follows them with a system message containing a new instruction, yet the next reply carries on as if the message weren't there. When a system message in this position gets ignored, the recommended adjustment concerns how the message starts. Anthropic's Claude API guidance is to open the system message with an introductory line.